To ask Claude a question from C#, a program builds a client, describes the request, and awaits the reply. With the Anthropic C# SDK, the user's text goes in a `UserMessageParam`, the model is chosen with a value such as `Model.ClaudeOpus5_6`, and both sit in a `MessageCreateParams` object beside `MaxTokens`. The call that sends the request is `Messages.Create` on an `AnthropicClient`.

```csharp
using Anthropic;
using Anthropic.Models.Messages;

AnthropicClient client = new();

MessageCreateParams parameters = new()
{
    MaxTokens = 1024,
    Messages = [new UserMessageParam { Content = "Name three sorting algorithms." }],
    Model = Model.ClaudeOpus5_6,
};

var message = await client.Messages.Create(parameters);
```